# Troubleshooting: an `orgPluginSettings` lock has no effect

**Applies to:** Claude Desktop on 3P, where the managed key `orgPluginSettings` locks tool permissions (`allow`, `ask` or `blocked`) on MCP servers that plugins provide.

**Symptom:** a tool is locked in the list, yet the call still goes through.

**Check the app version.** The key dates from version 1.8089.0. An older version skips the list and enforces no locks, which is why every device should be updated before the setting is rolled out.

**Look for a matching `managedMcpServers` entry.** When that key has an entry for the same server, the `orgPluginSettings` entry is ignored. The match is made on URL, and otherwise on name. Move the locks into the `toolPolicy` of the `managedMcpServers` entry. One case reverses this: on an operating system where that local (`stdio`) entry has no `command`, the `orgPluginSettings` entry is the one that applies.

**Check for Claude Code managed settings.** Without `parentSettingsBehavior: merge`, they usually win.

**Find out whether a hook made the call.** An `mcp_tool` hook follows its own rules:

- `blocked` stops the hook's call to a server that the app serves itself. Most servers in the org-plugins folder are of this kind.
- `ask`, or having no entry, can stop the call in SSH sessions. In local sessions neither one stops it on any plugin server.
- No permission value stops a hook's call to an SSH host's server, or to a plugin server that Claude Code runs.

Stopping a hook's call has a side effect to check as well: whatever the stopped hook guards can still run.